A small architecture firm runs its Claude Enterprise MCP tunnel on a single Docker Compose host, serving a drawing-archive assistant. The IT generalist plans to swap the tunnel's credential across two terminal windows, and hasn't checked how many clients the tunnel already has.

Both points need attention before starting. Replacing a connect token on Docker Compose briefly runs a second tunnel client beside the first: the new one reads the new token, and the old one is removed after the new one authenticates. The tunnel must therefore be below its tunnel client limit. An `at capacity` line in the new client's logs means the second client has to be removed.

All the steps also run in one shell, from the install's deployment directory. Later commands use the shell variables `OLD` and `NEW`, which an earlier step sets to identify the two clients.